**Reporting high memory usage in Claude Code**

If Claude Code is using a lot of memory, the file to send with a report is the one whose name ends in `-diagnostics.json`. Its companion, the `.heapsnapshot` file, should stay private, since credentials and the whole conversation can be inside it. Both come from running `/heapdump` (typed in full, with an optional `--with-text` flag), which saves a memory breakdown and a JavaScript heap snapshot. Look for them in `~/Desktop`; on a machine without that folder, they are in the home directory.